# Annotated listing: each line of an OIDC federation profile

The file below configures Workload Identity Federation (WIF) on Claude Platform, where the SDK trades a JWT from your identity provider (IdP) for a short-lived access token.

```json
{
  "version": "1.0",
  "authentication": {
    "type": "oidc_federation",
    "federation_rule_id": "fdrl_...",
    "service_account_id": "svac_...",
    "identity_token": {
      "source": "file",
      "path": "/var/run/secrets/anthropic.com/token"
    }
  },
  "organization_id": "00000000-0000-0000-0000-000000000000",
  "workspace_id": "wrkspc_...",
  "base_url": "https://api.anthropic.com"
}
```

- **`version`** sits at the top level and is a string, written as `major.minor`. The SDK supplies it automatically in config and credentials files. Deleting the line from a hand-authored config is allowed, because the SDK then assumes the current version.
- **`type`** is `oidc_federation` for a WIF profile.
- **`federation_rule_id`** and **`service_account_id`** are tagged IDs inside the `authentication` block.
- **`identity_token`** tells the SDK to read the IdP token from a file at `path`. With this object removed, the SDK looks in the environment for `ANTHROPIC_IDENTITY_TOKEN_FILE` or `ANTHROPIC_IDENTITY_TOKEN`.
- **`organization_id`**, **`workspace_id`**, and **`base_url`** are top-level fields.

The listing belongs at `<config_dir>/configs/<profile>.json` and contains no secret, so committing it or building it into an image is safe. The cached `access_token` and `expires_at` (plus `refresh_token` for interactive sign-in) live in `<config_dir>/credentials/<profile>.json`, a secret file that the SDK writes with mode `0600`.

Both the SDK and the `ant` CLI read this file. Claude Code and the Claude Agent SDK pick the active profile by the same steps (`$ANTHROPIC_PROFILE`, `<config_dir>/active_config`, `default`), so the listing authenticates them with no further setup.